Two developers at a greeting-card publisher are stuck on a choice. Their system writes custom verses on request, produces seasonal catalog text in bulk, and runs an agent session for large orders. All they want to watch is those requests and the tokens spent, and each developer fears the other's preferred setup would miss something.

For these needs, either kind of OpenTelemetry tracing for Claude is enough. SDK tracing, API tracing, and the two together all show:

- Messages API requests
- Message Batches API requests
- Sessions API requests
- Token usage

The decision can rest on other differences. SDK tracing is set up in code, needs no permission, and covers clients using the Anthropic SDK. API tracing is set up in the Claude Console or with the Admin API, requires Admin, and covers any client.